A garden-center chain wants Claude to turn supplier emails into machine-readable stock records, and finance wants a weekly spend figure pulled by script. Everything runs on AWS, with Rust services.

The first job fits Claude in Amazon Bedrock. The `bedrock-mantle` endpoint serves the Messages API at `/anthropic/v1/messages` and supports structured outputs, prompt caching, thinking and citations, plus Resumable Messages in beta. A basic call looks like this:

```rust
use anthropic::{
    platforms::bedrock_mantle,
    types::messages::{MessageCreateParams, MessageParam},
};

let client = bedrock_mantle::ClientBuilder::from_env()
    .region("us-east-1")
    .build()?;

let question = MessageParam::user("List the plants in this email: ...");
let params = MessageCreateParams::new("anthropic.claude-sonnet-5", [question], 1024);
let message = client.messages().create(params).await?;
println!("{}", message.text());
```

The finance script can't call the Usage and Cost endpoint, because `bedrock-mantle` doesn't offer it. The Message Batches, Models, Admin and Compliance endpoints are missing as well, so the emails can't be submitted as a batch job either.